**Excluding participants who cannot safely receive the intervention**

Devices and drugs are handled differently when Claude writes contraindication exclusions: a device protocol names anatomical barriers, while a drug protocol names class-specific ones, for instance autoimmune disease when the drug is an immunotherapy. Both cover allergy or hypersensitivity, earlier severe reactions and any condition that prevents safe administration. Heart-related exclusions sit in a separate group: significant arrhythmia or QTc prolongation, a recent MI (heart attack), unstable angina or CABG (bypass surgery), and uncontrolled hypertension above a threshold the protocol defines. Both groups come from the clinical-trial-protocol skill in Anthropic's GitHub repository anthropics/healthcare.